A customer of an online tutoring platform writes in, puzzled: she clicked the button to pay for Claude usage from her school's own account, landed on an unfamiliar domain, and could not find her school in the list. The platform uses Linked billing, a beta feature of Claude Platform OAuth, and the domain is expected. Approval happens on `auth.claude.com`. That page works with whichever Claude account is currently signed in to the browser, and the organizations it offers are limited to that account's Claude organizations. If she is signed in with an account that does not belong to the school's organization, the school will not be offered. The tutoring platform's onboarding text can name `auth.claude.com` in advance and ask customers to check which Claude account their browser is using.